Tomás administers Windows servers and writes all his automation in PowerShell. He also keeps a MacBook for travel, and he wants Claude Code to run commands in the shell he knows on both machines.

Claude Code's PowerShell tool is the match. Version 2.1.111, released April 16, 2026, announced that the tool was progressively rolling out on Windows. Windows users could opt in or opt out with the environment variable `CLAUDE_CODE_USE_POWERSHELL_TOOL`, which gave Tomás a way to choose for himself during the rollout.

On Linux and macOS, the tool could be enabled by setting that variable to `1`:

```bash
export CLAUDE_CODE_USE_POWERSHELL_TOOL=1
```

That route required the `pwsh` executable to be on PATH, so Tomás needed it there on his MacBook first.